Python 3.9 or newer, available on `PATH`, is needed alongside Claude Code with the plugin installed. Whether git is required depends on the job: scanning changes and suggesting patches both need a git checkout, while scanning a whole repository can be done without one. These are the prerequisites for running Anthropic's Claude Security plugin for Claude Code.